`anthropic-version` is a request header that the Claude API's beta Get Current Organization endpoint (`GET /v1/organizations/me`) accepts. It is defined as an optional string for this endpoint. Although optional, the header is included in the reference example, which sets it to `2026-10-21`:

```bash
curl https://api.anthropic.com/v1/organizations/me \
    -H 'anthropic-version: 2026-10-21' \
    -H "Authorization: Bearer $ANTHROPIC_API_KEY"
```